Downloading batch results on Claude Platform on AWS has no IAM action of its own. The results route, `GET /v1/messages/batches/{id}/results`, is authorized by the same permission as the metadata route, `GET /v1/messages/batches/{id}`. If a monitoring job is allowed to look up a batch's metadata, that grant also lets it pull the results. The shared action is `aws-external-anthropic:GetBatchInference`.